**Q: I'm new to porting Python to TypeScript. My understanding is that both toml translations in Anthropic's migration kit lost the ".0" on a value like 5.0. Is that correct?**

That's correct. The run1-toml difference report, in the code-migration-kit-with-claude-code repository, found that both TypeScript translations of toml 0.10.2's `encoder.py` emitted `5` where Python emits `5.0`. It described the loss as inherent to the JavaScript number model and ruled the case "both defensible," since the behavior was identical in both.

The only difference was that Translation A, the rulebook-based port, flagged the divergence, while Translation B, the scratch baseline, left it unflagged. Rulebook section S2 collapsed int and float to `number` without stating this consequence. The report said the rulebook should declare the loss accepted so the parity harness can normalize it (Amendment 4).